A plant-identification app sends photos to Claude. When its developer reviews failed eval cases, she sees the text prompt and has to hunt through folders for the picture. She also wants to note which camera took each shot.

Two optional per-row keys in `results.jsonl` cover this in the `/claude-api hillclimb` workflow, which improves an app through repeated eval rounds. `attachments` is a list of `{kind: "image"|"file"|"url", ref, alt?}` entries shown alongside the prompt, where `alt` may be left out. `meta` is an arbitrary dict surfaced in the transcript header, so her camera note can use any key she likes.

```json
{ "prompt_id": "case_3",
  "attachments": [{"kind": "image", "ref": "baseline/inputs/case_3.png", "alt": "leaf photo"}],
  "meta": {"camera": "phone"} }
```

Each `ref` is relative to the flow's root directory. The full viewer renders images inline. The lite report doesn't render artifacts, so there the referenced file is opened directly.